**I'm an admin in our Claude Enterprise org and a colleague asked me to add her IP to the allowlist. I thought admins could do that?**

Not in Claude Enterprise. The IP allowlist, a beta feature that limits access to covered Claude apps to listed IP ranges, can be changed there only by an owner or a primary owner. The admin role isn't enough.

Pass your colleague's address to someone with one of those two roles. The same rule holds during a lockout: in a Claude Enterprise organization, the person who fixes the list has to be an owner or primary owner.